`Host only` is a scope in Claude Code settings, where a scope describes how or where a key can be set. Keys with this scope take effect through just three routes: the `--settings` flag, the Agent SDK's `settings` option, or the SDK's `applyFlagSettings()` method. A `Host only` key supplied any other way does not take effect.